**Reading a custom tool worker one line at a time (Python SDK)**

In Claude Managed Agents (beta, header `managed-agents-2026-04-01`), a custom tool is a tool that your own code executes, and the worker of a self-hosted sandbox can be that code. The Python program below serves one such tool.

```python
import asyncio
import os
from anthropic import AsyncAnthropic, beta_async_tool
from anthropic.lib.environments import EnvironmentWorker
from anthropic.lib.tools.agent_toolset import beta_agent_toolset_20260401


@beta_async_tool
async def get_order_status(order_id: str) -> str:
    """Look up an order in the internal fulfillment system by order ID."""
    return f"Order {order_id}: shipped"


async def main() -> None:
    environment_key = os.environ["ANTHROPIC_ENVIRONMENT_KEY"]
    environment_id = os.environ["ANTHROPIC_ENVIRONMENT_ID"]
    async with AsyncAnthropic(auth_token=environment_key) as client:
        await EnvironmentWorker(
            client,
            environment_id=environment_id,
            environment_key=environment_key,
            workdir="/workspace",
            tools=lambda env: [*beta_agent_toolset_20260401(env), get_order_status],
        ).run()


asyncio.run(main())
```

**The imports.** Three modules are involved: `anthropic` supplies the client and the decorator, `anthropic.lib.environments` supplies the worker, and `anthropic.lib.tools.agent_toolset` supplies the built-in toolset. `EnvironmentWorker` is available in the Python, TypeScript and Go SDKs and in no others. The `ant` CLI worker cannot stand in for it, since it offers no means of registering a custom tool implementation.

**`@beta_async_tool`.** This decorator marks the async function as the tool's implementation. The body executes on the worker host, so the placeholder `return` can be replaced with a call to anything the sandbox can reach.

**`auth_token=environment_key`.** No Claude API key appears in the program. The environment key is enough to authorize posting custom tool results, which lets the API key stay off this host.

**`workdir="/workspace"`.** Create this directory first, because it has to exist before the worker starts.

**`tools=`.** The argument is a factory: a function that receives `env` and returns a list. Here the list unpacks the built-in toolset and appends `get_order_status`. Go calls the same factory `ToolsFunc`.